**So for "compaction" I call a second model to condense the history, then paste the result in?**

*That's how I handled long chats at my last job, and I assume the Claude API works the same way.*

That describes running your own summarizer, which is still an option, but it isn't what compaction means in the Claude API. With compaction, Claude writes the summary on the server, and the summary takes the place of the conversation's older turns. You need no summarization code. What you do write depends on the kind. Compaction on demand needs a loop that requests the summary and swaps it into `messages`. Compaction at a token threshold needs one parameter on your ordinary requests. Both kinds are in beta.